While designing a tracking sheet for incoming quote requests, an operations analyst asks whether she needs a third category for jobs worth quoting that still have a problem, such as a tight but achievable tolerance.

For results from the `customer-inquiry-intake` skill in Claude for Manufacturing, two categories cover it: `bid` and `no_bid`. Constraint violations, the specific points where a request conflicts with what the plant can build, are kept on their own list. A `bid` may arrive with items on that list, and the skill's bid/no-bid reference describes such a result as "a bid with reasoning, not a third recommendation." Her sheet can record the recommendation in one column and the violations in another, so a job with a listed violation still reads `bid`.